**Q: How do I construct a client for Bedrock's `bedrock-mantle` in PHP, and where does the region go?**

Instantiate `Anthropic\Bedrock\MantleClient` with `new`, and pass the region as the named argument `awsRegion`:

```php
use Anthropic\Bedrock\MantleClient;

// $region holds your AWS region
$client = new MantleClient(awsRegion: $region);
```

`MantleClient` is the Anthropic PHP SDK's class for reaching Claude on Amazon Bedrock (`bedrock-mantle`). It sits in the same namespace as `Anthropic\Bedrock\Client`, which is a different class: that one is for Amazon Bedrock (`bedrock-runtime`) and the `InvokeModel` API, and it is created through the static methods `::fromEnvironment()` or `::withCredentials()`. If your setup is `bedrock-mantle`, the class name to look for is the one with `Mantle` in it.